Priya runs support operations at a regional insurer. Her first attempt at ticket sorting gave Claude a comma-separated list of team names, and nothing told it where a billing question ends and a billing complaint begins. The Claude Cookbook guide "Classification with Claude" (published May 19, 2024) handles this by writing its 10 insurance categories as XML, which makes them easier for Claude to interpret. Every category becomes a `<category>` element with two children: `<label>` holds the name, and `<content>` describes which tickets belong there.

```python
import textwrap

categories = textwrap.dedent("""<category>
<label>Billing Inquiries</label>
<content> Questions about invoices, charges, fees, and premiums Requests for clarification on billing statements Inquiries about payment methods and due dates
</content>
</category>
<category>
<label>Billing Disputes</label>
<content> Complaints about unexpected or incorrect charges Requests for refunds or premium adjustments Inquiries about late fees or collection notices
</content>
</category>""")
```

Priya writes the remaining eight categories the same way and places the string in her prompt.